**Q: My understanding is that once fallback middleware is on a Claude SDK client, every call from that client is protected against refusals. Correct?**

That is too broad. Client-side fallback, the beta middleware that retries a refused request on your listed models, works only on the beta Messages method. A call of this form is eligible for a retry:

```
client.beta.messages.create
```

Anything outside the beta namespace goes through untouched, so a refusal on such a call is never retried, even though the client has the middleware.

There is a second way to end up with no retries: an empty fallback list switches the middleware off. If refusals are reaching your code without a second attempt, check the method that you call and confirm that the list contains at least one model.